The error type `session_rate_limited_error` identifies a trigger of a Claude Managed Agents (beta) scheduled deployment that was rate-limited while creating its session. The failed deployment run is recorded immediately and the platform does not retry it. The cron schedule simply tries again at its next occurrence. This error does not concern rate limits on API calls made inside a session, which the session handles itself. Failed runs can be listed in Python.

```python
for run in client.beta.deployment_runs.list(deployment_id=deployment.id, has_error=True):
    print(run.created_at, run.error.type, run.error.message)
```